A sailing school's lesson-planning agent should be able to draw on saved notes about each student. The developer, who defines it in Terraform for Claude Managed Agents on Amazon Bedrock, has so far written the agent's tool list by imitating JSON from an API call.

The Anthropic Terraform provider (`anthropics/anthropic`, in beta) has its own shape for this list. Entries in an agent's `tools` are keyed by tool type, so the type name is the key:

```hcl
{ agent_toolset_20260401 = {} }
```

Saved notes call for a memory store. On Amazon Bedrock (`platform = "bedrock"`), the agent can use one after this entry is added to its `tools`:

```hcl
{ memory_toolset_20261030 = {} }
```

API request bodies shouldn't be copied into Terraform, since shapes can differ. The agent resource's Terraform Registry page lists its arguments.